# Assumptions in older Claude code that Claude Opus 5.6 no longer matches

Messages API code often hard-codes how one model behaved. The table lists beliefs to search for when the new model ID is `claude-opus-5-6`. None of them has to cause a failed request to cause trouble.

| Assumption in the code | Written for | On Claude Opus 5.6 |
|---|---|---|
| The context window is 200k tokens | Claude Opus 4.5, 4.1 | It is 1M tokens, and no beta header is involved |
| Thinking from earlier turns disappears | Claude Opus 4.1 | Those blocks remain in context and count as input tokens |
| Tool arguments are always escaped one way | Claude Opus 4.5, 4.1 | Unicode characters or forward slashes might be escaped differently |
| String parameters arrive without newlines at either end | Claude Opus 4.1 | Leading and trailing newlines are kept |
| Image limits are 1,568 pixels on the long edge and 1,568 visual tokens | Claude Opus 4.6, 4.5, 4.1 | They are 2,576 pixels and 4,784 visual tokens |

## Fixes

For tool calls, read `input` (csharp, go: `Input`) with a standard JSON parser, and review any tool that compares strings exactly.

For images, update code that rescales point or bounding-box coordinates to the higher limits. The old numbers can yield wrong coordinates.

One habit is worth avoiding altogether: pruning thinking blocks, the records of a model's reasoning, because a conversation is changing models. Send the whole history, whether the switch is to Claude Opus 5.6 or away from it. The API discards any thinking block the target model can't read, and the dropped block isn't billed.